Model Armor is designed to detect and block three kinds of threat at runtime: prompt injection, tool poisoning, and data leakage. This characterization comes from the description of "Claude on Google Cloud: Monitoring and Securing Agents at Scale," a webinar from Anthropic and Google Cloud. How Model Armor is designed to do this is listed among the things that viewers of the webinar will learn.